**My moderation prompt string is built. Could you show the rest in Python, from calling Claude through to the return values?**

This is the pattern from Anthropic's definition-based example, where `client` is your Claude API client, `json` is imported and `assessment_prompt` asks for a JSON verdict:

```python
response = client.messages.create(
    model="claude-haiku-4-5-20251001",
    max_tokens=200,
    messages=[{"role": "user", "content": assessment_prompt}],
)

text_block = next(block for block in response.content if block.type == "text")
assessment = json.loads(text_block.text)

contains_violation = assessment["violation"]
violated_categories = assessment.get("categories", []) if contains_violation else []
explanation = assessment.get("explanation") if contains_violation else None

return contains_violation, violated_categories, explanation
```

The whole prompt travels as one user message. Haiku is chosen for lower cost, and output is capped at 200 tokens. Parsing uses the first content block whose type is `"text"`. A clean message yields `[]` for the categories and `None` for the explanation.